**Want to revoke Anthropic's access to our EFS S3 bucket but keep the data. Procedure?**

First read "Stop using your bucket" in Anthropic's Enterprise Frontier Safeguards (EFS) documentation, then delete the CloudFormation stack, the one named `anthropic-storage-<RoleDigest value>`. Deleting the stack is what ends Anthropic's access.

Four things survive the deletion: the S3 bucket, its bucket policy, its lifecycle rules and the KMS key. Retained data also stays in place until you delete it yourself. So if your goal later becomes getting rid of the data, that is a separate step, and removing the stack doesn't do it for you.